Credentials that arrive after a corporate login, come from AWS STS, and belong to a session of at most 12 hours point to one particular way of reaching Claude on the `bedrock-mantle` endpoint. The login with the identity provider happens first, the developer assumes a role next, and only then are the temporary credentials issued and used for signing each request. Claude in Amazon Bedrock calls this authentication path IAM assumed roles, and it is meant for identity-federated access.